A private equity vice president opens a valuation workbook, sees only two tabs, and goes looking for the grids that show how the share price moves when assumptions change. Under the dcf-model skill in Anthropic's financial-services GitHub repository, those sensitivity tables sit at the bottom of the DCF (discounted cash flow) sheet, from row 87 onward, and not on a separate sheet.

Three tables are stacked vertically:

1. WACC (weighted average cost of capital) vs Terminal Growth, rows 87-100
2. Revenue Growth vs EBIT Margin, rows 102-115
3. Beta vs Risk-Free Rate, rows 117-130

Each is a 5x5 grid, so each needs 25 cells with formulas. That makes 75 formulas in total, a number the skill describes as "required, not optional".